**Q: What did ChatPlace say it would work on next after its content and DM agents?**

Video was the stated next step in Anthropic's case study on ChatPlace. The company described extending its script-to-publication pipeline so that the same conversation that produces an Instagram carousel post could also generate short-form Reels. ChatPlace was also working on knowledge retrieval architectures as AI Agent, its product for DMs and comments, scales across thousands of concurrent accounts and millions of conversations. CEO Ilia Pankratov said, "We're figuring out how to surface the most relevant context from large, multi-account databases without sacrificing response quality or speed."